A loop that asks Claude many questions should keep running even if one Messages API response holds no text block. In Python, the fix is to search the response's content blocks for the first one of type `"text"` and fall back to an empty string when the search finds nothing:

```python
print(f"\nQ: {question}")
text = next((b.text for b in response.content if b.type == "text"), "")
print(f"A: {text[:200]}")
```

`response` comes from `client.messages.create(...)` in the Anthropic SDK, and `question` is the string that was asked. The fallback is the second argument to `next`, the `""` default.